# Fallback-model retry on non-retryable errors in Claude Code

The fallback model in Claude Code, the one used when the primary model can't serve a request, took on another job in version 2.1.166 (June 6, 2026). When the API rejected a turn with an unexpected non-retryable error, Claude Code retried that turn once on the fallback model. Four error types were excluded and still surfaced immediately: auth, rate-limit, request-size and transport errors.